`POST /v1/organizations/external_keys/{external_key_id}/validate` is the Admin API request that validates a customer-managed encryption key, which that API calls an external key. It's the step to take for an `external_key.failed` or `external_key.recovered` event from Claude Platform organization webhooks (beta), once your endpoint has returned `2xx`. Put the event's `data.id` in the path, and authenticate with an Admin API key or an `org:admin` token:

```
POST /v1/organizations/external_keys/ekey_011CZkZFr7KpXc4nMgSvQh3w/validate
```